Picture an agent that triages bug reports each morning in a fresh Claude Managed Agents (beta) session and should build on what earlier sessions recorded. That calls for memory that persists from one session to another. The way to provide it is to attach a session resource whose type is `"memory_store"`. A design that splits such memory into many stores has a limit to respect: no single session can hold more than 8, and a ninth exceeds it.